Never having seen a refusal in production is expected for an application on Claude Mythos 5, the release that followed the invitation-only `claude-mythos-preview`, since no safety classifiers ran on it. That history stops being a guide at the next version. There, safeguards tied to the organization's access program are active, and client code must handle `stop_reason: "refusal"`. The version that brings this change is Claude Mythos 5.1 (`claude-mythos-5-1`).